**What can break when the Anthropic SDKs change the API key header?**

*We're planning our move to Claude API version `2026-10-21`. I heard the key travels in a different header now. If the API accepts both, is there anything for us to do?*

Check everything that handles the request apart from the Claude API itself. The SDK and `ant` CLI versions for `2026-10-21` send the key as `Authorization: Bearer <key>`, so a proxy or gateway that reads or sets `X-Api-Key` needs to be switched to `Authorization`. The alternative is to leave the proxy as it is and send the key in `X-Api-Key` yourself.

Search your own program as well. Middleware, log filters, and test stubs that read `X-Api-Key` all need updating, because by default the key is no longer in that header.